**Typical computer use setup**

Computer use, the feature that lets Claude control a desktop environment, runs in an isolated environment for security. A typical setup involves:

- A Docker container running a desktop environment
- A browser instance that Claude can control
- A chat interface where you give Claude instructions
- Complete isolation from your main system

Claude acts on the desktop and browser in this isolated setup and not on your main system.